Getting computer use to work on Claude Sonnet 5.6 takes more than changing the model in an existing request. Sending the older `computer_20251124` tool produces a 400 error there, although Claude Sonnet 5.5 on Amazon Bedrock takes that tool. The agent loop must be updated, and because the tools change, the fix should go into new conversations. The replacement that Claude Sonnet 5.6 requires is the toolset named `computer_toolset_20260801`.